A paraplanner assembling a review document for the Nguyen family thinks a footnote would be tidy: a line noting that one account turned up in the custodian search but was excluded. She checks whether the workflow adds such a note.

It should not. Anthropic's Claude for Financial Advisors plugin includes rules for account-only systems, the systems whose records are accounts and their owners, such as custodians. An account outside the confirmed set, meaning the accounts the advisor said belong to the household, stays out of the household's figures and documents. The rules go further and keep it out even of a note saying it was left out. The stated reason is that the account may be another client's. A search by name can return accounts that don't belong to the household, so the Nguyen document mentions only what the advisor confirmed.